A past `expires_at` value on a Claude Files API file means the content is unusable while the record lingers. The endpoints behave as follows:

- `GET /v1/files/{file_id}/content` returns a 404 error.
- A Messages request referencing the file fails before inference.
- `GET /v1/files/{file_id}` still returns metadata for up to 30 days.
- List responses still include the file during that window.

Code that lists files has to compare `expires_at` with the current time to exclude expired entries.